**Shorter timeouts that made turns fail**

Priya runs developer tooling at a logistics company. Engineers complained that Claude Code sat too long on requests that never got an answer, so she cut the request timeout sharply. Within a day, several turns ended with `Request timed out`.

Her team's traffic goes through a Claude apps gateway, the container her company deploys to sign developers in and pass their requests to an upstream model provider. The setting she lowered, `API_TIMEOUT_MS`, can be reduced so that Claude Code retries an unanswered request sooner, but it has a floor. It must stay above the time the gateway takes to send the first bytes of a streaming response. A request that waits longer than the value times out, and every retry that waits as long times out too, so the turn can fail. Priya measures that first-byte time and raises the value above it.